**Inefficiencies (Claude Enterprise smart reports)**

Inefficiencies is one part of a smart report, the Claude Enterprise analysis of how a team uses Claude. It counts two kinds of sessions: those that produced nothing usable and those that were personal or off-topic. Their cost is reported alongside the count. Inefficiencies is shown only as an aggregate count and cost, so it offers no session summaries and no drilldown into the individual sessions behind the numbers.